A travel-booking assistant built on Claude retrieves destination notes before answering. Its developer wants to edit those notes, rerun her eval, and repeat until the dashboard's overall score rises. She has never confirmed that the notes reach the model during eval runs, or how the dashboard computes its figure.

This repeated edit-and-measure loop is hill-climbing, and the eval must be proven trustworthy before its first round. Two proofs are required. First, the mechanism being tuned, here the note retrieval, must be shown to be wired in. Second, the headline number must recompute from the raw per-case results.

Skipping these checks risks tuning against a disconnected mechanism or a mis-aggregated number. The loop would then "improve" an artifact of the measurement and ship nothing. She therefore confirms that the notes are in play and recalculates the score from individual cases before editing anything.